**Working directly inside a background session**

Sometimes a status row isn't enough and you want the whole conversation. From the table in Claude Code's agent view (a research preview feature), either `→` or `Enter` on the session's row hands the terminal over to that session, which then behaves as a full interactive Claude Code session. To go back to the table, make sure the prompt is empty and press `←`. Going in is called attaching, and coming back out is called detaching.